# Decision Guide: Which Call After a Claude Managed Agents Run?

Once a Claude Managed Agents session has done its work, the next Python SDK call depends on the question you have. Session calls are under `client.beta.sessions`, and file calls are under `client.beta.files`.

**"What state is this session in, and what did it use?"** Retrieve it by ID, then read `status` and `usage`.

```python
session = client.beta.sessions.retrieve(session_id="sesn_011CZxAbc123Def456")
print(session.status, session.usage)
```

**"Which sessions do I have?"** List them when you have no particular ID in hand.

```python
sessions = client.beta.sessions.list()
```

**"What files did the agent produce?"** That is a files call, scoped to the session. It surfaces what the agent wrote under `/mnt/session/outputs/`, with the entries held in `files.data`.

```python
files = client.beta.files.list(
    scope_id=session.id,
    betas=["managed-agents-2026-04-01"],
)
```

**"Where should I save a downloaded file?"** Choose a path made from IDs, such as `os.path.join(out_dir, f.id)` with `out_dir = os.path.join("session_files", session.id)`. Avoid `f.filename` for this purpose, since that value is untrusted.

**"How do I retire the session?"** The SDK has two distinct methods, one for deleting and one for archiving. Each takes `session_id`, and the choice is made by picking the method.

```python
client.beta.sessions.delete(session_id="sesn_011CZxAbc123Def456")
# or
client.beta.sessions.archive(session_id="sesn_011CZxAbc123Def456")
```

In short, `retrieve` answers questions about one session, `list` shows many, and `delete` and `archive` are the two separate management actions.